Reaching drug target data is one task and interpreting it is another. For the data and analyses inside the Open Targets Platform, Claude gets help with both through an interface and instruction built specifically for that purpose. They are delivered by the Open Targets connector, an integration that works through Claude's support for remote connectors.